**Progress updates are blocks, and only some models write them**

Progress updates, part of Claude's thinking feature on the Claude API, take the form of blocks. Claude Platform defines where these blocks sit and how they stream, so code can handle them by documented behavior. They are written only by the models that support them. An application therefore confirms model support first, then follows the position and streaming rules when it processes the blocks.